**Q: After I send `subscriptions/listen`, how do I know the MCP server accepted it, and what if I asked for something it can't do?**

Look at the first notification. In SEP-2575 ("Make MCP Stateless", Final, created 2025-06-18), a Model Context Protocol server begins by sending `notifications/subscriptions/acknowledged`, typed as `SubscriptionsAcknowledgedNotification`. Its `notifications` param holds only the types that the server supports and has agreed to honor. If you request `toolsListChanged` and `promptsListChanged` from a server that supports the former but has no prompts, the second is left out:

```json
{
  "jsonrpc": "2.0",
  "method": "notifications/subscriptions/acknowledged",
  "params": {
    "notifications": { "toolsListChanged": true }
  }
}
```

Compare that set with your request. The current MCP specification is authoritative over this accepted design.